**Q: First time submitting to the Claude plugin directory, and validation says "This is a macOS or Windows system file". I didn't write any system files! What is it complaining about?**

It has found one of four entries in your plugin folder, the folder that contains `.claude-plugin/plugin.json`: `.DS_Store`, `Thumbs.db`, `desktop.ini`, or `__MACOSX`. Any of them blocks submission, so this isn't a warning you can skip.

Remove the entries from the plugin folder, push the change, and select **Re-validate** on the **Source** step of the form, because the existing report covers only the commit that validation read. The same problem has a different label later on. After you submit, the scan that runs on new commits reports it as **Files in the repository the scanner won’t accept**.